**How to step away from a Claude Code session without losing its work**

Agent view, a research preview opened with `claude agents`, lists background sessions: Claude Code conversations that run with no terminal attached. These steps move work there and back, with the version that introduced each behavior.

1. **Background a foreground session.** Press `←`. One press has been enough since v2.1.196; before that, Claude Code needed two presses, with a footer hint and a confirm. The `/background` command is the other route. Version 2.1.199 made both carry the session's `/color` to the new row, and v2.1.195 extended the carry-over of in-flight background work to Windows.

2. **Or exit while work is running.** When the `Background work is running` dialog appears, pick `Move to background and exit`, an option added in v2.1.198. That release also brought background subagents into the exit handoff: they resumed from their transcript on the next wake and were no longer reported as failed.

3. **Leave background shell commands alone.** Since v2.1.196 they have survived the session's process being stopped, restarted, or updated, including on Windows. Setting `CLAUDE_CODE_DISABLE_BG_EXIT_HANDOFF=1` disables that handoff.

4. **Return to the conversation.** Attach from your shell:

```bash
claude attach <id>
```

   Version 2.1.195 made attaching to a stopped session switch immediately, removing a blank screen that could last five seconds.

5. **Leave again.** Inside `claude attach <id>`, v2.1.198 changed `←` and `/exit` to go to agent view, where previously they exited to the shell. Use `Ctrl+Z` when you want the shell.